"Which channels should I add Claude to first?" is one of the most frequent questions from startup teams that are new to Claude Tag, which puts Claude in a team's Slack channels. Michael Segner and Jacqueline Wibowo set out to help answer it by talking to eight high-growth startups about their own use of the product. Anthropic released the result on November 13, 2026, under the title "The Claude Tag guide for startups."